`DefaultHttpxClient` is the class to hand to `http_client` when a synchronous client in the Anthropic Python SDK needs custom HTTP settings, a proxy being the typical example. Its asynchronous counterpart is `DefaultAsyncHttpxClient`. Either one keeps the default timeouts and connection limits of the SDK in place. A raw `httpx2.Client` should not be used as a substitute, and a client built from the `httpx` package must never be passed.

```python
from anthropic import Anthropic, DefaultHttpxClient

client = Anthropic(
    http_client=DefaultHttpxClient(proxy="http://my.test.proxy.example.com"),
)
```